**How Claude Code writes output in screen reader mode**

Claude Code's screen reader mode is an opt-in mode that replaces the visual terminal interface with plain, linear text for screen readers such as VoiceOver and NVDA. Running `claude --ax-screen-reader` turns it on for one session.

Everything in this mode is flat text. The interface chrome is drawn without box-drawing characters, and no cue depends on color alone. Content that hasn't changed is never redrawn, and a progress spinner appears as static text.

Two kinds of structured content get a linear form. A table in one of Claude's replies is written as `Header: value` sentences rather than as a grid of box characters. A diff is written as plain text, one line after another, with `+` on added lines and `-` on removed lines. That format lets you hear the change proposed in a file edit approval prompt before you give an answer.

The output also stays available. Claude Code leaves whatever it prints in the terminal's scrollback, where your screen reader's review commands or the terminal's search can reach earlier turns. The `tui` setting is ignored in this mode, and Claude Code prints scrolling text rather than using fullscreen rendering. Attached background sessions are the exception: attaching to one with `claude attach` or from agent view enters the terminal's alternate screen, which has no native scrollback.

Every message in the transcript opens with a label that the screen reader announces. Your own messages begin with `you:`, Claude's replies with `claude:`, Claude's thinking with `thinking:`, and tool activity, such as a file edit or a command run, with `tool:`. These labels are searchable, so a scrollback search for one of them moves you between sections of the transcript.